**Listing Claude skills with a gcloud access token**

A gcloud access token is the credential for listing skills on Google Cloud (Anthropic managed), where it is sent as the bearer token. The project and the workspace are placed in the URL path, filled here from `ANTHROPIC_GOOGLE_CLOUD_PROJECT` and `ANTHROPIC_GOOGLE_CLOUD_WORKSPACE_ID`, and the example has no workspace header. After the `invoke` segment, the path ends in `/v1/skills`, which is the beta List Skills endpoint of the Claude API.

```bash
curl https://claude.googleapis.com/v1/projects/$ANTHROPIC_GOOGLE_CLOUD_PROJECT/locations/global/workspaces/$ANTHROPIC_GOOGLE_CLOUD_WORKSPACE_ID/invoke/v1/skills -H 'anthropic-version: 2026-10-21' -H "Authorization: Bearer $(gcloud auth application-default print-access-token)"
```